**Catching a wrong OAuth setting before users do**

A failed sign-in is how a mismatch between a managed MCP server and its **OAuth** setting shows up in Claude Desktop. To find such a mismatch ahead of an announcement, an administrator logs in to Claude Desktop as an organization member and goes through the server's sign-in, repeating this for every server. The manual check is needed because no connection test for MCP servers exists in the Enterprise Admin Console.